The shortest path to an agent that browses or uses a desktop skips writing the control code altogether. With the browser or computer toolset (beta, in Anthropic's Python and TypeScript SDKs), you start from a provider's driver, the class that operates the environment. Setup details come from that provider's own docs. In TypeScript the first step is the import, shown here with an invented package and class that stand in for a real provider's:

```typescript
import { ExampleBrowser } from "example-browser-provider"; // made-up provider

const browser = new ExampleBrowser();
```

That instance then goes in the tool runner's `tools` list, and you close it when finished.